The `efs-2026-10-01` beta value is handled two ways by the Anthropic SDKs for Python, TypeScript, C#, Go, Java, PHP, Ruby and Rust. On External Storage requests, the SDK adds `anthropic-beta: efs-2026-10-01` automatically. An External Storage is Anthropic's record of your bucket in the Admin API. On workspace requests that set `inference_data_privacy`, such as attaching or detaching customer-owned storage, the SDK leaves the header out, and you pass the value to the SDK yourself. This applies to Enterprise Frontier Safeguards, in beta on Claude Platform.